Chen administers the customer system at a solar installation company, where several integrations already draw on a shared usage allowance. The sales operations team now wants an AI assistant to run large batches of record updates, and Chen asks whether that activity will be counted against the allowance.

It will. The Claude marketplace listing for the Zoho CRM connector states, under security and access, "Calls count toward your Zoho CRM API credits." When Claude makes calls through the connector, whether to query modules, update records in bulk, or change workflow rules, those calls are counted against the Zoho CRM API credits. Chen should therefore include Claude's connector calls alongside the existing integrations when planning how the company's Zoho CRM API credits get used.